**`socket_path` and `trust_domain` in a `workload_api` block**

`socket_path` and `trust_domain` are the settings of `workload_api`, a block accepted by the SPIRE OIDC Discovery Provider (the service that publishes the signing keys Anthropic fetches for Claude API federation). With this block, the provider gets the bundle through a SPIRE Agent's Workload API. It replaces `server_api`, which connects to SPIRE Server's privileged API socket. Two situations call for it: the provider should have no access to the Server API, or the provider's node cannot reach the Server.